The body of a `slack_channel_set_up_settings_refused` error in the Claude Tag API (beta, for Claude Enterprise organizations only) shows how channel setup errors are laid out. The `error` object carries `type`, `message` and `details`, and `details` holds the error code together with the new channel's ID. The `request_id` field is at the top level.

```json
{
  "type": "error",
  "error": {
    "type": "invalid_request_error",
    "message": "settings.model: must be a model the organization is offered",
    "details": {
      "error_code": "slack_channel_set_up_settings_refused",
      "slack_channel_id": "slch_011CZkZmRt4vNq8sHbYw2KdX"
    }
  },
  "request_id": "req_018EeWyXxfu5pfWkrYcMdjWG"
}
```